A small studio built its game-asset pipeline agent on the Claude Agent SDK. The lead reads that Claude Fable 5.2 rejects requests whose history has been altered, and she blocks out a week to audit how conversations get assembled.

That audit isn't needed for this change. Claude Fable 5.2 and Claude Mythos 5.2 return a 400 error when a request fails the prefix check, the test of whether anything before a thinking block changed after the model produced it. Nothing changes, however, when the requests are built by one of these:

- Claude Code
- claude.ai
- Claude Managed Agents
- the Claude Agent SDK

Her agent falls under the last item. The rule matters for code that builds its own Claude API requests, so any separate script at the studio that does so is where review time belongs.